A research assistant has used LlamaIndex's `AnthropicMultiModal.complete()` in Python, where the prompt and picture are handed over on every call. Now she is extracting typed records from a picture and wonders what to put between the parentheses when she runs the extraction.

With `MultiModalLLMCompletionProgram`, LlamaIndex's program for parsing an image into a Pydantic object, the Claude Cookbook's multi-modal notebook (March 8, 2024) leaves them empty. The images (`image_documents`) and the prompt (`prompt_template_str`) are given at construction time through `from_defaults`, and the program is then called with no arguments:

```python
image_documents = SimpleDirectoryReader(input_files=["ark_email_sample.png"]).load_data()

llm_program = MultiModalLLMCompletionProgram.from_defaults(
    output_cls=TickerList,
    image_documents=image_documents,
    prompt_template_str=prompt_template_str,
    multi_modal_llm=AnthropicMultiModal(max_tokens=300),
    verbose=True,
)
response = llm_program()
```

In this code `TickerList` is the Pydantic class for the result, and `prompt_template_str` is a string asking for the stock information as JSON matching that schema.